**Test plan for a Python app that streams with `BetaRefusalFallbackMiddleware`**

This beta middleware in the Claude Python SDK retries a message that ends in `stop_reason: "refusal"` on the next model in a fallback list. A refusal may include a credit token, which the middleware forwards with the retry. The default `betas` value, `fallback-credit-2026-07-01`, enables the token, and an empty `betas` list means refusals have none.

| Scenario | Expected result in Python |
| --- | --- |
| Refusal that carries a token | Retry, as in every SDK |
| No token, nothing streamed yet | Retry |
| No token, output already started | Refusal returned, as in every SDK |

The second row is language-specific. Go and PHP match Python, while TypeScript, C#, Java, and Ruby return that refusal to the caller, so a test suite shared across languages needs two expectations.

For each scenario that retries, assert the shape of the stream:

- `message_start` appears exactly once, because the fallback model's events join the stream that is already open.
- The number of `fallback` blocks equals the number of handovers.
- The last `message_delta` includes `usage.iterations`.

Add a follow-up-turn test too. When a handover happens partway through a stream, Python's middleware removes the `fallback` block from the history but nothing else in that turn, and the same holds for TypeScript and Ruby. Your own code must leave out what came before the last `fallback` block: thinking blocks, `connector_text`, `tool_use`, and any `server_tool_use` with no result. Have the test confirm that none of these is in the outgoing history.